**VectorIndex and BM25Index share an interface**

`VectorIndex` and `BM25Index` are the two Python search classes in the multi-index RAG (retrieval-augmented generation) pipeline from the Claude Academy course on Claude with Google Cloud's Vertex AI. `VectorIndex` handles semantic search with embeddings, and `BM25Index` handles lexical keyword search. Their APIs are nearly identical: `add_document()` adds a text chunk, and `search()` returns chunks and scores. Because the methods work the same way in both classes, wrapping them in a single `Retriever` class is straightforward.

```python
index.add_document(document)   # adds a text chunk
index.search(query_text, k)    # returns chunks and scores
```